**`SearchResultBlockParam` field types at a glance**

`anthropic.SearchResultBlockParam`, the Anthropic Go SDK struct for a Claude API `search_result` block of retrieved text, mixes simple and structured fields. `Source` and `Title` accept plain strings. `Content` accepts a `[]anthropic.TextBlockParam` slice, with the passage in an element's `Text`. `Citations` accepts an `anthropic.CitationsConfigParam` struct.

```go
anthropic.SearchResultBlockParam{
    Source:    "https://docs.example.com/backups",                              // string
    Title:     "Backups",                                                       // string
    Content:   []anthropic.TextBlockParam{{Text: "Backups run nightly."}},      // slice
    Citations: anthropic.CitationsConfigParam{Enabled: anthropic.Bool(true)},   // struct
}
```